The Kubernetes MCP Server in the Claude plugin marketplace on claude.com has three requirements and one optional extra. First, kubectl, the Kubernetes command-line tool, must be installed and in the PATH. Second, there must be a valid kubeconfig file with contexts configured. Third, the user needs access to a Kubernetes cluster configured for kubectl, such as minikube, Rancher Desktop or GKE. Helm v3, installed and in the PATH, is marked optional.